**A step to add after copying the async tutorial program**

Your own tools will sometimes go wrong: a job on another system refuses to launch, or a tool that normally returns in seconds raises an error. The programs in the Claude docs tutorial "Build an async tool loop" don't cover this for tools that you add, so the handling is yours to write. Catch the error so that the Messages API loop carries on. The call itself still needs an answer, and for both a slow tool that couldn't start and a quick tool that broke, that answer is a `failed` result.